Sunil, a Common Room workspace admin, likes the idea of saving a report's list but worries about duplicates appearing without anyone approving them. The manager-report skill in the Common Room plugin builds in checks before and after it turns a list into a segment.

Before creating anything, Claude is told to ask first, showing the segment's name, record type and count. It also checks with `commonroom_list_objects` for an existing segment of that name. Sunil can therefore see what he is approving and learn whether the name is already taken.

Once the records are in, Claude reports what was added and anything that was rejected, with the reason. It then offers a next step: enrolling the segment's contacts or adding them to a call list, through the contact-actions skill.